Transcripts remain until you delete them when an agent runs multi-agent programs in Claude Managed Agents, since a session is a stateful resource. Eligibility for ZDR (zero data retention) is absent, with one exception: self-hosted Managed Agents under Legacy ZDR. These terms apply to workflow runs, which are offered in beta on Claude Models on Google Cloud (Anthropic managed), Claude Platform on AWS, and the Claude API under the beta header `managed-agents-2026-04-01`.